**Q: Why can't I assign `block.text()` to a `String`? Claude API, Java SDK, looping over the response.**

`block.text()` returns an `Optional<T>`, not the string. Each item in `client.messages().create(params).content()` is a `ContentBlock`, which can be one of several variants, so `block.text()` and `block.thinking()` give you an `Optional` for that variant. Getting the string takes two steps: open the `Optional` with `.ifPresent(...)` or `.stream().flatMap(...)`, then call `t.text()` on a text block or `t.thinking()` on a thinking block, which holds Claude's reasoning.

```java
Message response = client.messages().create(params);

response.content().stream()
    .flatMap(block -> block.text().stream())
    .forEach(t -> System.out.println(t.text()));

for (ContentBlock block : response.content()) {
    block.thinking().ifPresent(t -> System.out.println(t.thinking()));
}
```